Selling a bundle or kit draws down the stock of the components inside it, so a Shopify store that offers bundles prompts a question to the owner about component tracking before the figures are believed. Orders that were cancelled or refunded are another thing to watch, and they are excluded from the units-sold count. Claude follows both rules under the inventory-planner skill in Anthropic's Small Business plugin.